`artifacts_deleted` and `files_retained_fresh` on Claude Code's `claude_code.retention_sweep` OpenTelemetry event (v2.1.227 or later) are both floors. `artifacts_deleted` totals the items the retention cleanup sweep deleted across the data directories it covers, session files included. It isn't an exact file count, since some sweeps record a whole removed directory tree as one item and a few cleanup passes add nothing to it. `files_retained_fresh` counts files that were inspected and left alone because they are still within the retention period. Only per-file sweeps count those, and a nonzero value is the normal steady state.